**Omitting `"$defaults"` in managed `autoMode` lists**

`"$defaults"` keeps the built-in Auto mode classifier rules. In tasks and local Code sessions of Claude Desktop on 3P, Claude Code combines managed-settings `autoMode` lists with the `environment`, `allow`, and `soft_deny` lists Claude Desktop sends, which start with `"$defaults"`. If your list omits it:

- **`allow` or `environment`** with entries: built-in entries aren't restored, though Claude Desktop's own entries apply. Before Claude Desktop 6.6395.0, Claude Desktop's list restored the built-in `environment` entries.
- **`soft_deny`**: built-in rules are kept.
- **`hard_deny`**: your list can replace the built-in rules.